Has a long-running Claude agent dropped its history when its usage report looks tiny after hours of work? With prompt caching in use, the history is still in the prompt; it was served from cache and is therefore counted in `cache_read_input_tokens`. Adding that value to `cache_creation_input_tokens` and the uncached count confirms it. The small figure, around 4K for example, is `input_tokens`, which on the Claude API reports only the portion processed without the cache.